# Worked example: applying the employment-legal memo template to a disputed meeting

This hypothetical shows how the memo template in the internal-investigation skill of Anthropic's employment-legal plugin (claude-for-legal repository) handles one allegation. A complainant says that a manager made a certain remark in a meeting, and the manager denies it. A third employee confirms only that the meeting took place, which nobody disputes.

**Who is assessed.** The Credibility Assessment is a standalone part of the memo, reserved for witnesses whose credibility is determinative, meaning that the finding turns on which account is credited. The complainant and the manager qualify. The third employee does not.

**How they are assessed.** Each of the two gets an entry covering internal consistency, corroboration, motive and demeanor. Demeanor holds the attorney's observations from in-person interviews. If the manager was not interviewed in person, or nothing was observed, that line stays blank. Each entry ends with Credit, Do not credit or Partially credit, and states the basis.

**Which policy is cited.** Suppose the company revised its conduct policy after the meeting. Relevant Policies cites the version in effect when the alleged conduct occurred, identifies that version, and leaves out the later one. A policy with no bearing on the issues is also omitted.

**What is recommended.** Recommendations are grouped by action type:

- Disciplinary action, if any, with the basis stated and not just the outcome.
- Policy or process changes, if a gap in policies contributed.
- Training, if indicated.
- Further investigation of threads not fully resolved.
- Monitoring, meaning any follow-up needed.

If an account mentioned a calendar invite that was never obtained, that open thread would fit under further investigation.